Getting from a prototype to a real product takes iteration, and Bubble found that its AI app generator, which produced a complete app in one pass, was not enough for that. Users of the no-code platform needed a way to refine and extend the generated app. Bubble answered with a Claude-powered assistant inside the editor, called the Bubble AI Agent.